**Q: New here. We're a Claude Console organization. What kind of credential do I send to the Usage and Cost Analytics API?**

Send an Admin API credential. For Claude Console organizations, the Usage and Cost Analytics API (beta) accepts a Console Admin API key, or another Admin API credential such as an access token that carries the `org:admin` scope.

If you use a key with the SDK, put it in the `ANTHROPIC_API_KEY` environment variable. With an access token, set `ANTHROPIC_AUTH_TOKEN` and leave `ANTHROPIC_API_KEY` unset.

You may also come across `read:analytics` keys for this API. Those are the credential for Claude Enterprise organizations, since the type of organization determines what you authenticate with.